Fatima keeps the maintenance calendar for a manufacturing company's IT team. The team has deployed its security vendor's agent into Claude Cowork, and a colleague calls it a one-time job, adding that every future version is verified automatically.

Both claims need correcting. In the endpoint detection and response (EDR) sensor integration, in beta for Team and Enterprise plans, the EDR vendor maintains the sensor package for the local Cowork virtual machine (VM). Claude Desktop checks the package's signature at each VM start, but that signature covers only the package file. Updates that the sensor downloads later fall outside it.

Signatures also expire within two years. Because Claude runs the install script only when the signature is valid, admins have to deploy a re-signed package from their vendor. Fatima adds a calendar entry to obtain and roll out that re-signed package.